Priya has inherited a Terraform configuration for her company's Anthropic organization. A colleague once set up a way for an outside identity system to obtain Anthropic access, and she wants to read those settings in code.

The Anthropic Terraform provider, which is public beta software and may introduce breaking changes, includes the `anthropic_federation_rule` data source for this. It reads a federation rule: an authorization rule binding an external OIDC (OpenID Connect) identity to Anthropic. `terraform init` installs the provider from the Terraform Registry when a configuration uses `source = "anthropics/anthropic"`. That is the only official address; a provider installed from any other address could read her Anthropic credentials.

```hcl
data "anthropic_federation_rule" "existing" {
  federation_rule_id = var.federation_rule_id
}
```

The rule's settings then appear as read-only attributes such as `match`, `target` and `oauth_scope`.